**Finding which skill name Claude Code refused**

An interactive Claude Code session tells you at startup, through a notice, that some skill or command names were refused for the characters they contain. To identify the name, launch `claude --debug` from your shell and look through the debug log for `[names]`. Fix it by renaming the folder or file or by changing the `name:` frontmatter line. A session restart is then needed, with one exception: files in a directory Claude Code watches for changes don't require it.